**Q: I want a ping whenever a new message shows up with "urgent" or "ASAP" in the subject. How would I do that in the email-agent demo from claude-agent-sdk-demos?**

Write a TypeScript listener for the `email_received` event, which Anthropic's email-agent demo triggers when a new email arrives. Its handler receives the `Email` object and the `ListenerContext`, which provides `notify`. The demo's urgent watcher does what you describe:

```typescript
export const config: ListenerConfig = {
  id: "urgent_watcher",
  name: "Urgent Email Watcher",
  enabled: true,
  event: "email_received"
};

export async function handler(email: Email, context: ListenerContext): Promise<void> {
  const subject = email.subject.toLowerCase();
  if (!subject.includes("urgent") && !subject.includes("asap")) return;

  await context.notify(`Urgent email: ${email.subject}`, { priority: "high" });
}
```

Lowercasing the subject first means "ASAP" matches as well as "asap".